A call to Claude Opus 5.6 can complete as a normal response even though a safety classifier declined the request. An application that passes every normal response straight to its next step would treat such a case as a finished answer. The response might name a category for the refusal, but the dependable signal is the stop reason, which an application compares against `"refusal"`:

```text
stop_reason: "refusal"
```